Claude Managed Agents, a beta feature for running autonomous agents, is not eligible for zero data retention (ZDR). There is one exception: self-hosted Managed Agents under Legacy ZDR. A session in Managed Agents, which is a running agent instance working on a task, is a stateful resource. The transcript of a session persists until you delete it.